**The `--comment` flag for `/code-review:code-review`**

In a Claude Code GitHub Action workflow, the `--comment` flag in the `/code-review:code-review` prompt is what gets the review onto the pull request, so keep it. The output takes one of two shapes: an inline comment on each issue that Claude finds, or a single summary comment when it finds none. The `code-review` plugin provides this skill.

```yaml
prompt: "/code-review:code-review --comment ${{ github.repository }}/pull/${{ github.event.pull_request.number }}"
```